Two header-row looks are available for tables in tear sheets made by the S&P Global plugin: black bold text on D6E4F0 by default, or white text on the ACCENT color 2E75B6. The second is switched on with the optional `accentHeader` option. A second option, `fontSize`, overrides the default text size of 17 half-points (8.5pt). Both are passed as the third argument, after a string array of headers and an array of string arrays for rows, to the tear-sheet skill's `createTable`:

```javascript
// headers: string[], rows: string[][], options: { accentHeader?, fontSize? }
createTable(headers, rows, { accentHeader: true })
```